# Decision Guide: NetSuite, MYOB or Zoho Books in tax-season-organizer

Anthropic's tax-season-organizer skill (Small Business plugin) has two modes: a quarterly estimate based on net profit, and a year-end 1099 list of contractor payees. It treats ledgers as peers and uses whichever is connected. What Claude is instructed to do depends on that ledger.

**If NetSuite is connected,** both modes work. The profit and loss report (P&L) comes from `ns_runReport`, and vendor bill payments by payee come from `ns_runCustomSuiteQL`. The fields match the QuickBooks path, and a vendor's tax-ID field serves as the W-9 signal.

**If MYOB is connected,** only quarterly mode applies. MYOB is read-only and covers the P&L side, supplying net profit by month or quarter with a prior-year comparison. It has no bank balances, no data older than the current and prior two financial years, and no contractor or payee detail. The payee list must come from PayPal, Stripe or a CSV.

**If Zoho Books is connected,** both modes are assembled from document lists, because there are no report endpoints.

- Quarterly: take `list_invoices` from January 1 to quarter end with `response_option=3` (summed `total`), and subtract `list_expenses` for that range, summed on `total`. Label the result an invoiced-and-recorded estimate, not a P&L; the accountant confirms the basis. `get_organization` provides `country_code`, `currency_code` and `fiscal_year_start_month` for the Step 0 country check and year-to-date dates.
- Year-end: call `list_contacts` with `contact_type=vendor`, read `track_1099` (Zoho's 1099-eligible flag), and treat `tax_id_type` or tax ID presence as the W-9 signal. Sum `list_expenses` per `vendor_id` by payment year.

**If that Zoho Books business uses bills,** vendors paid that way are invisible, since there is no bill object or vendor-payment list. Say so, and request the Payments Made or Vendor Balances export.